Produced here, or produced by an account linked to this one: a developer asking whether saved model thinking will work in a given Claude API account is checking for one of these two conditions. If neither is true, the saved content doesn't work there. The rule belongs to the thinking blocks of Claude Haiku 5.5, the response content blocks whose `type` is `thinking`. It is a behavior change from Claude Haiku 4.5, and it comes into play only when stored conversations are sent again through another account.